**`0 9 * * 1` means nothing to me. When will the Field monitor agent run, and what else has to sit next to that string?**

It runs every Monday at 9:00 Pacific time. The string is a cron expression, a five-field pattern for recurring times, read as minute, hour, day of month, month and day of week. Here the minute is 0, the hour is 9, the two asterisks match any day of the month and any month, and the final 1 is Monday.

In the Claude Managed Agents quickstart, the expression belongs to a `schedule` block in Field monitor's deployment YAML, along with a type and a time zone:

```yaml
schedule:
  type: cron
  expression: "0 9 * * 1"
  timezone: America/Los_Angeles
```

The Pacific part comes from `timezone`, because the expression itself carries no zone.